**Q: I'm new to the Claude API and want to sketch out a data class before I make any calls. When I fetch one version of a skill, what does the JSON look like?**

The beta Get Skill Version endpoint (`GET /v1/skills/{skill_id}/versions/{version}`) returns a `BetaSkillVersion` object. An example 200 response looks like this:

```json
{
  "id": "id",
  "created_at": "2024-10-30T23:58:27.427722Z",
  "description": "description",
  "name": "name",
  "skill_id": "skill_01JAbcdefghijklmnopqrstuvw",
  "type": "skill_version"
}
```

Six fields appear in it: `id`, `created_at`, `description`, `name`, `skill_id` and `type`. The `created_at` value is a timestamp, and `type` is set to `"skill_version"`. The values shown for `id`, `name` and `description` are placeholders.